# Troubleshooting: unexpected return types from organization webhooks in the Anthropic Python SDK

**Applies to:** the beta resource `client.beta.organization.webhooks` in the Anthropic Python SDK, which manages an organization's webhook endpoints by `webhook_endpoint_id`.

**Symptom: the result of `create` has a different type from the result of `retrieve`.**
This is expected. `create(**params)` (POST /v1/organizations/webhooks) returns a `BetaNewOrganizationWebhookEndpoint`. The type without "New" in its name, `BetaOrganizationWebhookEndpoint`, belongs to `retrieve(webhook_endpoint_id)` (GET /v1/organizations/webhooks/{webhook_endpoint_id}) and to `update(webhook_endpoint_id, **params)` (POST /v1/organizations/webhooks/{webhook_endpoint_id}). Annotate the two kinds of result separately.

**Symptom: a helper typed for the telemetry destination list does not match the webhook list.**
The two lists use different page types. `client.beta.organization.telemetry_destinations.list(**params)` (GET /v1/organizations/telemetry_destinations) returns a `SyncPageCursor[BetaTelemetryDestination]`, and connector lists use `SyncPageCursor` too. The webhook method `list(**params)` (GET /v1/organizations/webhooks) returns a `SyncPage[BetaOrganizationWebhookEndpoint]` instead.

**Symptom: cleanup code treats a deletion result as the original object.**
Each deletion returns a dedicated type. `webhooks.delete(webhook_endpoint_id)` sends DELETE /v1/organizations/webhooks/{webhook_endpoint_id} and returns a `BetaDeletedOrganizationWebhookEndpoint`. Its telemetry counterpart, `telemetry_destinations.delete(destination_id)`, sends DELETE /v1/organizations/telemetry_destinations/{destination_id} and returns a `BetaDeletedTelemetryDestination`.

**Symptom: regenerating the signing secret does not return an endpoint object.**
An endpoint's signing secret is regenerated through a dedicated method whose result is a `BetaOrganizationWebhookEndpointSigningSecret`. The call is POST /v1/organizations/webhooks/{webhook_endpoint_id}/regenerate_signing_secret:

```python
secret = client.beta.organization.webhooks.regenerate_signing_secret(webhook_endpoint_id)
```